**What exactly is a "session" in Claude Managed Agents? I already made an agent, so why do I need another object?**

The agent and the session play different roles. In Claude Managed Agents (beta), a session is an instance of an agent inside an environment. You create the agent and the environment separately, and each session then points at one of each. The session is also what holds the conversation history, keeping it across multiple interactions, so a follow-up message arrives in a conversation that already includes the earlier exchanges. Having an agent resource is therefore only part of the setup: you also need an environment, plus a session that references both of them.